**`tools` and `disallowedTools` in a subagent definition**

The `tools` and `disallowedTools` fields decide what a non-fork Claude Code subagent can use. A fork is a subagent that inherits the parent conversation, and these four cases describe the other kind:

- Neither field set: the subagent inherits every tool available to subagents.
- `tools` only: it gets the listed tools, plus Read, Write and Edit when `memory` is enabled.
- `disallowedTools` only: it can't use the listed tools.
- Both set: `disallowedTools` takes precedence, and a tool listed in both is removed.